In February 2026, a local historian's research tool needed to read a century of digitized town newspapers together, roughly 600k tokens, so that Claude could trace one family across decades. Splitting the archive into chunks kept breaking the connections.

The 1M token context window was the fit. As of February 5, 2026, it was in beta and covered three models: Claude Opus 4.6, which was added that day, plus Claude Sonnet 4.5 and Claude Sonnet 4. Long context pricing applied to requests exceeding 200k input tokens, so a 600k-token request fell under it.

The terms changed afterward. On March 13, 2026, the 1M window left beta for Claude Opus 4.6 and Claude Sonnet 4.6 at standard pricing with no beta header. On March 30, 2026, Anthropic announced that the beta for Sonnet 4.5 and Sonnet 4 would retire on April 30, 2026.